`transparency_log_leaf_index` is an integer on an `anthropic_access` activity, the Access Transparency event delivered through the Compliance API Activity Feed. It gives the event's zero-based position in the organization's transparency log (beta), an append-only, signed record that can be verified independently of Anthropic's serving systems. The field is present whenever the event has a leaf in that log and absent otherwise.